**Looping over Message Batch results with the Python SDK**

*First batch done! What Python call gives me the results, and how do I tell which request each one belongs to and whether it worked?*

Iterate over `client.messages.batches.results()` with the batch's ID. Claude's Python SDK streams the results file in memory-efficient chunks, and you process one result at a time. On each item, `result.custom_id` identifies the request, and `result.result.type` gives the outcome: `succeeded`, `errored`, `canceled` or `expired`.

```python
import anthropic

client = anthropic.Anthropic()

for result in client.messages.batches.results("msgbatch_01HkcTjaV5uDC8jWR4ZsDV8d"):
    match result.result.type:
        case "succeeded":
            print(f"Success! {result.custom_id}")
        case "errored":
            print(f"Error {result.custom_id}")
        case "canceled" | "expired":
            print(f"Never sent {result.custom_id}")
```

Results can arrive in any order, so rely on `custom_id` and not on position.